Suppose you submit a batch of Claude API requests, and by mistake one of them is marked for a customer's Claude organization to pay while the rest are ones you pay for. The rest still run normally, and the refusal affects just the marked request. Message Batches treat the Linked billing beta this way: a request that tries to bill a linked customer is rejected individually, without stopping the batch's other requests.